**Q: A colleague told me we have to implement the MCP auth extensions, and I'm worried they'll change how the core protocol behaves. True?**

Neither claim holds. Authorization extensions for the Model Context Protocol (MCP) are additional authorization mechanisms on top of the core protocol, and the MCP authorization specification (version 2026-07-28) describes them as optional: each implementation chooses whether to adopt them.

They are also additive. An extension does not modify or break core protocol functionality. It adds new capabilities while core protocol behavior is preserved. You can therefore build an MCP client or server with no extensions at all, or adopt one when you need its mechanism. The supported extensions are listed at https://github.com/modelcontextprotocol/ext-auth.